Reading an advisor's advice in client code stops working once the executor, the model receiving the advice, becomes Claude Fable 5.2. With the beta advisor tool, a Claude Opus 4.8 executor could use a plaintext advisor, Claude Opus 4.8 itself for example. The choice on Claude Fable 5.2 narrows to `claude-fable-5-2` or `claude-mythos-5-2`, and each encrypts what it sends back. Any logic built on the advice text should be removed during migration, because the advice now arrives as an `advisor_redacted_result` block.